A connector that can write adds data risk, and that can change who must approve it in a Claude Enterprise rollout. Claude Academy illustrates this with its example company, Pluto. There, every connector grant that writes is co-signed by the risk lead for Payments & Trust. Ownership of the wider decision on surfaces and connectors, called Access, stays with the IT lead, who is also responsible for Pluto's directory and sign-in.